**`failed to download skill`**

`failed to download skill` is a message that the runner logs inside a sandbox in the claude-quickstarts Daytona demo. It appears because the skills API only accepts the environment key, the self-hosted environment's credential, and by default that key stays on the host and is not placed in the sandbox. Skills are therefore not downloaded. The runner records the message and carries on.